**Our gateway rejected one of Claude Code's `anthropic-beta` header values with a 400. Why did our log show the same request again right after?**

That second request is Claude Code's retry without a rejected beta value. When an LLM gateway or its upstream answers with a `400` that rejects an `anthropic-beta` value by name, and the value is one this retry covers, Claude Code sends the request one more time with that value removed. Later requests leave the value out too, for a period that depends on which value was rejected and how the error was worded. Check the client version if you expect this and don't see it: most of the values the retry covers need Claude Code v2.1.314 or later.